**Q: So after I set up a query in a data-explorer playground, the Copy Prompt button hands me the raw SQL?**

No. The data-explorer template of the Playground plugin for Claude Code tells Claude to frame the copyable prompt as a specification of what to build, not the raw query itself. A playground is an interactive HTML page whose generated prompt you paste back into Claude. The template's sample prompt states the join, filters, grouping and top-10 ordering in plain language:

> "Write a SQL query that joins orders to users on user_id, filters for orders after 2024-01-01 with total > $50, groups by user, and returns the top 10 users by order count."